# Scheduling pipeline runs for four Anthropic Terraform provider changes

A team's pipeline runs one `terraform apply` per merged pull request, and its provider block uses the Claude API. Four tasks are queued, and each has to be split into pull requests.

**Replacing a protected resource: three merges.** The first contains only `deletion_protection = false`, because turning deletion protection off needs an apply of its own. The second performs the replacement. The third restores `deletion_protection = true`. Destroying the resource would take just the first two.

**Renaming a service account that a federation rule targets: three merges.** A rename replaces the account, so the team adds `lifecycle { create_before_destroy = true }` at the outset. Terraform then creates the new account and updates the rule before it archives the old one. The applies turn protection off, change the name, and turn protection back on, in that order.

**Moving deployments to a new agent: two merges.** The first adds the new agent's resource block, updates each deployment's `agent` argument (including `version` if it is set), and turns off deletion protection on the old agent. The second removes the old agent's block, and it waits until the first apply has succeeded. Removing the old agent any earlier would archive its deployments permanently.

**Attaching an encryption key: two merges with a validation between them.** On the Claude API, the `anthropic_external_key` resource is applied alone and the key is validated before `external_key_id` is set on the `anthropic_workspace`. The provider block's platform decides this, wherever the key lives. On Claude Platform on AWS, the team would declare the key resource and set `external_key_id`, and attaching would check the key. On either platform, Anthropic must have access to the key first, and the attachment is irreversible.